**Q: A colleague said Claude can't draft our nonprofit's AI policy unless web search is turned on. Is that right?**

Not quite. In Claude Academy's "Generate an AI policy" use case, web search is listed as optional context. The required context is something else: uploading your existing policies, such as a data privacy policy or code of ethics. Enabling web search is still worthwhile. With it on, Claude can gather best practices in nonprofit AI governance, common policy frameworks and considerations specific to your sector before it starts drafting the customized policy. Your uploaded documents tell Claude about your own commitments and wording, and web search adds relevant context from the wider nonprofit field.